The default AWS Region provider chain is what the Java SDK uses to find a region for Claude in Amazon Bedrock (`bedrock-mantle`) when you call `BedrockMantleBackend.fromEnv()`. Besides the environment, the chain checks your AWS config file and EC2 instance metadata. Without that call, the Java SDK doesn't read the environment at all.

```java
AnthropicClient client = AnthropicOkHttpClient.builder()
    .backend(BedrockMantleBackend.fromEnv())
    .build();
```